Anthropic CLI 2.7.0, released on 2026-11-05, added one feature to the `ant` command-line tool: support for signing organization members out everywhere. It was an API feature. The release fell between 2.6.0 (2026-11-04), which added Microsoft Foundry support, and 2.8.0 (2026-11-09), which extended the usage and cost reports.